# `ElicitationResultHookInput` in the TypeScript Agent SDK

`ElicitationResultHookInput` is what the TypeScript Agent SDK defines as input for the `ElicitationResult` hook event. It requires `mcp_server_name`, the name of an MCP (Model Context Protocol) server, and `action`, which is `"accept"`, `"decline"` or `"cancel"`. Its optional members are the string `elicitation_id`, a `mode` of `"form"` or `"url"`, and `content`, typed `Record<string, unknown>`.

```typescript
type ElicitationResultHookInput = BaseHookInput & {
  hook_event_name: "ElicitationResult";
  mcp_server_name: string;
  elicitation_id?: string;
  mode?: "form" | "url";
  action: "accept" | "decline" | "cancel";
  content?: Record<string, unknown>;
};
```